Helen administers workstations whose home directories are on a network share. A colleague running an older Claude Code build reports something odd: he was signed in yesterday, the share filled up overnight, and now his commands say `Not logged in`.

The version number matters here. Before v2.1.318, Claude Code could overwrite a stored login that was still valid with an empty file when it saved the login file on a full network filesystem, and commands run afterward reported `Not logged in`. Helen runs `claude --version` on his machine to see whether it predates v2.1.318. To get him working again, she has him delete unneeded files on the filesystem holding `~/.claude` (or the `CLAUDE_CONFIG_DIR` directory), then sign in with `/login` or `claude auth login`.